During a code review, a penetration tester named Oskar finds what looks like an exploitable flaw in the Model Context Protocol (MCP) project. He wants maintainers to see it quickly, and his first thought is to describe it in the project's busiest chat channel or to open a ticket on GitHub.

Both options are ruled out, because a vulnerability must never be posted in a public channel. Channels on the MCP Contributor Discord are public by default, and GitHub Issues are meant for reproducible bugs, scoped documentation tasks, and CI and release tasks.

The MCP project's channel for vulnerabilities is security advisories. Oskar should read the MCP Security Policy, which vulnerability reports follow, and submit his finding as a security advisory while keeping the details out of Discord's public channels, Issues and Discussions.